**When my tool throws, say because the calendar rejects more than 10 attendees, I let the exception end the Claude agent. Isn't that the right call, since there's no result to return?**

The error message is itself something to return. Catch the exception and send its text to the Claude API in a `tool_result` block flagged with `is_error: true`. Claude receives the flag and the text, and can then retry with corrected input, ask the user to clarify, or explain the limitation. In this Python SDK code, `block` is the `tool_use` block that requested the call and `run_tool` is your function that executes it:

```python
try:
    result = run_tool(block.name, block.input)
    tool_results.append({
        "type": "tool_result",
        "tool_use_id": block.id,
        "content": json.dumps(result),
    })
except Exception as exc:
    tool_results.append({
        "type": "tool_result",
        "tool_use_id": block.id,
        "content": str(exc),
        "is_error": True,
    })
```